**Q: I just joined, and IT says Claude Code here is "managed from the admin console" and I have to sign in. I have a laptop and a desktop. What do I type?**

Your company manages Claude Code from the Enterprise Admin Console, and you sign in on each computer you use, so do this on both machines. In a terminal, run:

```text
claude auth login
```

The browser may ask you to sign in with your email. Select your organization's name and click Authorize. If the browser displays a code, paste it into the terminal. Once you're signed in, close any Claude Code sessions that are still open, and then start a new one:

```text
claude
```

If your organization uses a gateway or sets a base URL, Claude Code asks you to approve its address at that point.